**Fixing a hand-written loop over uploaded files**

Priya's audit script walks through every uploaded file with a loop she wrote herself: check `has_more`, take `last_id`, pass it as `after_id:`. On a newer Anthropic Ruby SDK the loop fails.

Since version 1.67.0 (2026-08-27), the beta method `client.beta.files.list` returns an `Anthropic::Internal::PageCursor` with `data` and `next_page_`, and it paginates with `page:` / `ids:`. That replaced `Anthropic::Internal::Page`, which had `data`, `has_more`, `first_id` and `last_id` and used the `before_id:` / `after_id:` arguments.

Priya can rewrite the loop around `next_page_` and `page:`. She can also drop it in favor of `auto_paging_each`, which the release left unchanged:

```ruby
client.beta.files.list.auto_paging_each do |file|
  puts file
end
```

Scripts that already used `auto_paging_each` need no pagination changes.